**What do I set to get the Claude Agent SDK sending metrics and logs to my OpenTelemetry collector? I went looking for a Python option for it.**

You enable the export through environment variables. Set these five, replacing `your-collector` with your collector's host:

```bash
export CLAUDE_CODE_ENABLE_TELEMETRY=1
export OTEL_METRICS_EXPORTER=otlp
export OTEL_LOGS_EXPORTER=otlp
export OTEL_EXPORTER_OTLP_PROTOCOL=grpc
export OTEL_EXPORTER_OTLP_ENDPOINT=http://your-collector:4317
```

The first variable has `CLAUDE_CODE` in its name, and it applies here because the Claude Agent SDK shares the Claude Code runtime. The next two select `otlp` for metrics and logs, and the last two set the protocol to `grpc` and name the endpoint. These settings are optional, and the agent runs the same with or without them.